# One civil chart request, stage by stage

Consider a lawyer who asks for a civil element chart, which maps the elements of a cause of action or defense against the evidence. The tool is the `/claim-chart` skill in the litigation-legal plugin of Anthropic's claude-for-legal repository, and in this illustration two things are not yet set up.

**The request is refused.** Before building anything, Claude is told to check `~/.claude/plugins/config/claude-for-legal/litigation-legal/matters/_log.yaml` for the matter slug. The slug is absent, so Claude must decline and route the lawyer to `/litigation-legal:matter-intake`. The skill calls this gate unbypassable, since intake runs the conflicts check and writes the log row.

**The profile is found incomplete.** The practice profile `CLAUDE.md` still contains `[PLACEHOLDER]` markers. The lawyer may run `/litigation-legal:cold-start-interview` (about 2 minutes) or say "provisional". This lawyer says "provisional".

**The forum is identified.** Pattern instructions vary: California has CACI, New York has NYPJI, the federal circuits have pattern charges, and states have their own variations. Claude is to ask for the state and court and flag which controls.

**The record is loaded.** Claude is told to read the complaint or counterclaim for the counts actually pleaded and any answer for the affirmative defenses actually pleaded. It also loads the pattern jury instruction source, the governing statute if the claim is statutory, and the evidence corpus of deposition transcripts, declarations, produced documents and expert reports.

**The chart is delivered with tags.** Provisional mode uses US jurisdiction, middle risk appetite, a lawyer role and no practice-level playbook, working from the pleadings and the elements as pleaded. The reviewer note and every row are marked `[PROVISIONAL]`, and the output ends by recommending the cold-start interview.